**Why a filename alone does not upload the file**

Writing `file: "contract.pdf"` in a Ruby upload to the Claude Files API looks like naming a file, but the Anthropic Ruby SDK sends those characters as the file's contents and never reads `contract.pdf` from disk. To have the real document uploaded with SDK 1.64.0 or later, convert the location first:

```ruby
require "pathname"

file = client.files.upload(
  file: Anthropic::FilePart.new(Pathname("contract.pdf"), content_type: "application/pdf")
)
```

The difference comes from the type of the value: the fix replaces a plain `String` with a `Pathname`.